**Porting note: a plugin status checker moves to Go and Java**

A checker written against the raw JSON of the Claude Enterprise Plugins API is being rewritten with the Go SDK, with a Java version to follow. The field names change, and two habits from the original should be dropped.

**Names by SDK language**

| JSON field | Java, PHP | C#, Go |
| --- | --- | --- |
| `served_version_pinned` | `servedVersionPinned` | `ServedVersionPinned` |
| `content_scan` | `contentScan` | `ContentScan` |
| `updated_at` | `updatedAt` | `UpdatedAt` |

**Meaning to preserve.** A plugin carries two version pointers. `served_version_id` identifies what members get, and `latest_version_id` identifies the newest version. The pin flag defaults to `false`, and the served version then normally tracks the newest. A gap opens while a version waits, which means it is stored but held back for its content scan.

**Habit one: looping until the pointers match.** The loop may never end. A waiting version can stay unserved for good, for instance when the scan fails or an upload cancels the wait. While scanning is on, it is served only once its own scan reads `completed` with `pass` or `warn`, and then normally without anyone selecting it.

**Habit two: watching the plugin object.** In Go, the plugin's `ContentScan` says nothing about the waiting version, and `UpdatedAt` might not move when that version is stored. The same holds for `contentScan` and `updatedAt` in Java. The port should fetch the version, normally the newest one, and read its scan result:

```
GET /v1/organizations/plugins/{plugin_id}/versions/{version}
```